**The tunnel client logs `relay authenticated`, so our Claude Enterprise MCP tunnel on Docker Compose is verified, right? My test tool call didn't leave anything in the proxy log, though.**

It isn't verified yet. `relay authenticated` shows that Anthropic accepted the connect token, while verification depends on the tool call. Within 2 minutes of the call, this command should print a line with your connector's hostname in `request_host`:

```bash
docker compose logs --since 2m mcp-proxy | grep "request completed"
```

When `mcp-proxy`, the stack's proxy, has no line for the call, your next job is to find where the request failed. The same applies when the line's `status` is anything other than `200` or `202`. The one exception is a `401` before sign-in, which is normal.